# A conversation about the Files API and one leftover header

Two engineers were looking at a TypeScript service that runs Claude Managed Agents sessions through the Anthropic SDK and collects the files of each session afterwards.

"I read that the Files API is out of beta," Priya said. "Can every beta value on our file calls go?"

"All but one," said Tomas. "The Files API needs no beta header now, and neither does the Skills API. But look at this call."

```typescript
await client.beta.files.list({
  scope_id: session.id,
  betas: ["managed-agents-2026-04-01"],
});
```

"That value isn't a Files API beta," he went on. "It belongs to Managed Agents, which is still in beta. The `scope_id` filter narrows the list to one session's files, and that filter requires `managed-agents-2026-04-01`."

"Doesn't the SDK add it? It does for our session calls."

"It does for those. `client.beta.files` leaves it out, so this call has to name it explicitly."

Priya opened another module. "This one sends `files-api-2025-04-14`, and the one beside it sends `skills-2025-10-02`. Nothing has failed."

"Those requests keep working. The catch is the response: as long as the old header is sent, you get the old beta response shape. Before deleting either one, check which shape the parsing code expects."

"And the small reporting job that skips the SDK and builds its own HTTP request for a session's files?"

"The rule is the same, written as a header. Because the job filters by `scope_id`, it has to send this."

```
anthropic-beta: managed-agents-2026-04-01
```